# Questions and answers: approvals and commands in Claude Code Desktop

**What decides whether Claude asks before acting?**
The permission mode does. In Claude Code Desktop, the **Code** tab of the Claude desktop app, this setting controls how much Claude can do without your approval.

**Which modes can I pick from?**
The modes include Auto, Manual, Accept edits, and Plan. The current one appears in the row under the prompt box.

**Does Auto mode mean that nothing checks Claude's actions?**
No. In Auto mode a classifier reviews actions in the background. When an action is risky, the classifier blocks it rather than asking you about it.

**How do I see what Claude changed in Auto mode?**
Claude applies its file changes, and an indicator such as `+12 -1` appears so that you can review them in the diff view.

**Can Claude check the changes so that I'm not the only reviewer?**
Yes. Enter `/code-review` in the prompt box, and Claude reviews the changes itself.

**Where do I find the other commands that start with a slash?**
There are two ways in. Type `/` in the prompt box, or click **+** and choose **Slash commands**. Both let you browse three kinds of entries: built-in commands, custom skills, and plugin skills. A skill is a reusable prompt that you invoke when you need it.